**Q: Slash commands in Claude Code already inherit the conversation's permissions, so why would anyone bother setting `allowed-tools`?**

The frontmatter reference in Anthropic's plugin-dev plugin names three reasons to set this field, which restricts or specifies the tools a command can use.

Security comes first: the field can restrict a command to safe operations, as in a read-only command.

```yaml
allowed-tools: Read, Grep  # Read-only command
```

Clarity is the second reason, since the field documents which tools the command requires.

```yaml
allowed-tools: Bash(git:*), Read
```

The third is Bash execution, meaning the field enables bash command output.

```yaml
allowed-tools: Bash(git status:*), Bash(git diff:*)
```

In these examples, the text in parentheses is a command filter, so `Bash(git:*)` allows only git commands.